**Stuck before step one: prerequisite problems with EFS storage on Google Cloud Storage**

These entries cover obstacles met while preparing a Google Cloud Storage bucket as customer-owned storage for Enterprise Frontier Safeguards (EFS, beta), where a bucket in your cloud account holds a workspace's Sealed Safety Data.

**I can't find Connect storage.** On Claude Platform, open the Data retention page in the Claude Console and select **Organization** at the top.

**Google Cloud Storage isn't selectable there.** Contact your Anthropic account team, and hold off on the setup until you have done so.

**I'm not sure that I'm the right person.** Getting the setup file and connecting the bucket belong to an Organization Admin. On Claude Models on Google Cloud (Anthropic managed), this means a holder of `roles/claude.admin` on the project whose organization will use the bucket. The organization also needs EFS access, which on Claude Platform shows as a **Configure** button on the Programs page.

**I'm Project Owner, but I need to change an organization policy.** Policy changes call for `roles/orgpolicy.policyAdmin` on the Google Cloud organization, and Project Owner doesn't include it.

**I'm not Project Owner.** You then need all four of `roles/storage.admin`, `roles/cloudkms.admin`, `roles/iam.roleAdmin` and `roles/serviceusage.serviceUsageAdmin` on the project.

**My Terraform is version 1.8.** Upgrade to 1.9 or later, and install the Google Cloud CLI as well.

**A cleanup job removes buckets in the project I picked.** The setup needs a project in which no automation removes custom roles, grants or buckets.